**Q: Can I list the Slack workspaces we've set up in Claude Tag from Terraform?**

Yes. The Anthropic Terraform provider, which is in public beta and installs from the source address `anthropics/anthropic`, includes a data source named `anthropic_beta_claude_tag_slack_workspaces`. It returns the Slack workspaces set up in Claude Tag as a read-only list called `items`. None of its arguments is required: `betas`, `include_inherited`, `max_items` and `slack_workspace_id` are all optional, so an empty block is a complete configuration.

```hcl
data "anthropic_beta_claude_tag_slack_workspaces" "all" {}
```

Because the provider is beta pre-release software, Anthropic warns that there may be breaking changes that require updates to your configuration.